**`prompt` hooks on Stop and SubagentStop (Claude Code 2.1.294)**

A `prompt` hook attached to the Stop or SubagentStop event in Claude Code can be phrased as an instruction, for example "Carry on if the build is broken". Claude Code 2.1.294, released October 8, 2026, improved how hooks written in that instruction style are judged. The stated effect was that Claude became less likely to stop early. The improvement named those two events and that hook type specifically. Running `claude --version` shows which version is installed.